Highlight AI is a context-aware desktop assistant that appears in Anthropic's "Powered by Claude" directory, a curated list of businesses that use Claude. Its entry says the assistant automatically detects meetings and tasks, transcribes calls, and helps with writing and research, and it carries two category tags: Communications and Data and analytics. Otter.ai sits in the same directory under Communications only. Otter.ai provides AI-powered transcription and meeting notes, automatically converting speech to text and generating summaries.